Someone who wants Claude to work on a task beside them, rather than only answer questions, can find a mode for that in the Claude desktop app. It isn't meant as an upgraded chatbot; the way of working itself changes. Anthropic's introductory video pitches it as "Claude Code for the rest of your work," with Claude Code being the mode developers use to build software. The mode is named Claude Cowork.